Individual team members can skip uploading brand assets in Claude Design, because the organization's brand can already be chosen for them when a new design begins. That happens once an Owner or Primary Owner makes a design system the default. A company with several brands, or with sub-teams that need their own look, can have more than one design system.